Get User Profile (`GET /v1/user_profiles/{user_profile_id}`) in the Claude API returns a user profile, the record of an entity a platform serves. Its example 200 response has eleven top-level fields: `id`, `access_type`, `created_at`, `enforcement_actions`, `enforcement_status`, `external_user_details`, `metadata`, `name`, `programs`, `type` and `updated_at`. This excerpt shows four of them with their example values:

```json
{
  "access_type": "application",
  "enforcement_actions": [],
  "enforcement_status": "unrestricted",
  "type": "user_profile"
}
```